**`error.details.error_code` in List RBAC Roles errors**

`error.details.error_code` is the location in the response body where the Claude API's List RBAC Roles endpoint (`GET /v1/organizations/rbac_roles`, Claude Enterprise organizations only) puts its endpoint-specific error codes. Those codes are `organization_type_not_supported` and `parent_organization_required`, each returned with HTTP status 400. They are not the only possible failures, because the endpoint can also return the general HTTP errors that any method can return.